Every preview branch of a furniture-design app gets its own keyless CI setup on the Claude API, and the cleanup script runs three separate Terraform destroy steps by hand to get the order right.

Anthropic's Terraform provider can handle the ordering. A federation rule ties an issuer (the service that signs a workload's identity tokens) to the service account the workload acts as. The API can't archive an issuer or service account while an unarchived rule still refers to it, so the rule must go first. Terraform destroys it first when the rule's `issuer_id` and `target.service_account.service_account_id` are resource references rather than literal strings. These are the two relevant arguments inside `anthropic_federation_rule`:

```hcl
issuer_id = anthropic_federation_issuer.github.id
target = {
  service_account = { service_account_id = anthropic_service_account.ci.id }
}
```

Written this way, the rule is removed before the issuer or the service account.